Late in a hackathon, a student named Jun finds that his Zoom chat app's sign-in step is broken. His request for an access token comes back as a web page instead of a token, and on another try it returns a 404.

The `build-zoom-team-chat-app` skill in the Zoom plugin for Claude includes an OAuth endpoint sanity check for this symptom. It gives two addresses:

- Authorize URL: `https://zoom.us/oauth/authorize`
- Token URL: `https://zoom.us/oauth/token`

The skill says that if `/oauth/token` returns a 404 or HTML, the app should use `https://zoom.us/oauth/token`. Jun should find where his code builds the token request and compare the full address with that one. Both OAuth addresses are on `zoom.us`, while the message endpoints, such as `https://api.zoom.us/v2/chat/users/me/messages`, are on `api.zoom.us`.